**Users of my app can go back and fix a typo in a message from several turns ago. Could that cause trouble on Claude Opus 5.6?**

It can, if your requests send thinking blocks back. Thinking blocks are the content blocks of type `thinking` in the model's responses. When a Messages API request to Claude Opus 5.6 includes them in the conversation history, the earlier turns must stay unchanged, and a request that edits them can return a 400 error.

Correcting an old message edits an earlier turn, so check what your code puts in `messages` after a user makes that fix. The rule holds whichever model you're migrating from. For teams on Claude Opus 5.5, it's one of the first two things to check, along with the data retention requirement.